One way a local community's views reach Anthropic's product teams is through the person who leads that community. To help that person influence what gets built, Anthropic offers access to features before their release and to Builders Council sessions. The people who get this access and bring their community's perspective to the product teams are Claude Community Ambassadors.